"Optimize code performance quickly," Anthropic's claude.com article of October 6, 2025, describes how performance work usually begins. In its account, the typical trigger is a user complaint or a monitoring alert. Developers then turn to profiling tools, which show where an application spends its time; the article names Chrome DevTools, New Relic and Datadog. With those tools they examine flame graphs, identify CPU hotspots and correlate slow functions with business logic.